Sales Navigator Guide by Khalid Saidi is a plugin in the Claude marketplace, listed at claude.com/marketplace/plugins/guide-for-sales-navigator. Its listing describes it as an "Independent guide to LinkedIn Sales Navigator" and states plainly that it is "Not affiliated with LinkedIn." The guide's material is made of the author's paraphrased notes on Sales Navigator's help articles, so it is Khalid Saidi's account of the product and not LinkedIn's own documentation. The listing page offers an "Add to Claude" link.